The Clarivate IPOne CompuMark Trademark MCP server lets users do four things quickly, according to its listing in the Claude marketplace: assess result volumes, retrieve record details, access goods text, and open full-text records. From these abilities the listing concludes that the server is "a strong fit for brand clearance, watch support, and trademark research workflows."